**Storage destinations after the last workspace lets go**

**Storage destinations** in the Claude Console shows a customer-owned Amazon S3 bucket as **Draining** once you've taken it off every workspace. During that status, both the bucket and Anthropic's access to it must stay. Deleting the storage destination is what ends **Draining**; on Claude Platform on AWS, the bucket remains **Draining**. Wait to remove Anthropic's access until the delete finishes or your Anthropic account team tells you to go ahead. This is part of Enterprise Frontier Safeguards, in beta.